**We're configuring Claude Desktop through the Enterprise Admin Console and would like to point Windows users at a non-Microsoft `ssh.exe`, or at a copy installed in each user's profile. Will that work?**

Neither connects when the setting comes from the Enterprise Admin Console. Two kinds of `sshClientPath` value are affected: one that names an SSH client that isn't Microsoft's, and one whose path starts with `%LOCALAPPDATA%\`. Leaving the value in the registry isn't a workaround, because the console's configuration replaces the registry's `sshTransport` and `sshClientPath` even if it omits those keys. With `sshClientPath` unset, a usable client for Claude Desktop is Microsoft OpenSSH (Win32-OpenSSH) 9.4 or later.